**Q: I saw Anthropic published research on how people double-check Claude. Can I cite it as evidence of how the typical AI user behaves?**

No. The Anthropic Education Report "How people check Claude's work," published on Claude Academy, makes no prevalence claims beyond its own sample. Anthropic used Anthropic Interviewer to ask 129 Claude Academy participants what discernment looks like when they work with Claude, and participants shared stories of recent work, including how they vetted its quality and accuracy.

Most respondents had used Claude daily for six months or longer, which is well above the general population. That makes the report useful for cataloging good practice among power users and limited for anything else. Cite it for the habits experienced users have developed, and attach its percentages only to those 129 people.